Better output consistency and quicker onboarding for developers were the results Anthropic's case study attributed to one step at Bristol Myers Squibb: writing the company's design patterns and technical stack into its coding tool. The pharmaceutical company was also looking at whether the approach could help scientists, manufacturing teams and sales representatives ramp up sooner and spend their effort on higher-value work; that extension was still being explored. The tool was Claude Code, and the codifying was done through Skills and MCP integrations.